**Q: Download paths with backslashes, error messages with quotes: escape them myself first?**

Leave that to the API. When the browser use tool (`browser_toolset_20260801`) renders a download entry from your `browser_state` block's `state_changes` into text for Claude, it surrounds `url`, `path` and `error` with double quotes. It also escapes any double quotes and backslashes found inside those three values. Your executor shouldn't add an escaping layer to the values beforehand.

Escaping and sanitizing are separate matters, though. All three fields end up in text Claude reads and should be treated as untrusted input, so the API's quoting doesn't remove the need to clean them. The `url` in particular comes from the remote server and should be sanitized before you report it.